When staff join or leave her university's events office, Marisol wants a script to add or remove them as hosts in Zoom Events, and to show what is currently there. She needs the exact permissions for each step.

The Hubs group of the granular OAuth scopes reference, in the partner-built Zoom plugin in Anthropic's knowledge-work-plugins repository, lists five Zoom Events endpoints. A granular scope is the permission string matched to an endpoint, and each of these also comes with an `:admin` suffix:

- List hubs: `zoom_events:read:list_hubs`
- List hub hosts: `zoom_events:read:list_hub_hosts`
- List hub videos: `zoom_events:read:list_hub_videos`
- Create a new hub host: `zoom_events:write:hub_host`
- Remove a hub host: `zoom_events:delete:hub_host`

Adding and removing are separate scopes on the same `hub_host` resource, so Marisol's script needs both the write and the delete scope, plus the read scopes for whichever lists it displays.